A platform architect has a wish list for her next agent. It should remember lessons from earlier runs, get better over time, run overnight with nobody watching, and work beside systems that live on her company's own network.

Anthropic has added capabilities to Claude Managed Agents that line up with each wish. Agents can now learn across sessions with built-in memory. They can improve themselves through features that Anthropic names dreaming, outcomes and multiagent orchestration. For unattended work, they run on scheduled deployments with credentials stored in vaults. To operate inside a customer's own perimeter, they use self-hosted sandboxes and MCP tunnels. Anthropic says that new capabilities arrive regularly.